A receiver that verifies signatures may start rejecting finding notifications after a project move, and each rejected message is dropped once a few retries have failed. This happens because non-Slack webhooks were given a new signing secret and now use Standard Webhooks signatures, so the receiver has to be updated. Slack webhooks require nothing. The behavior applies to project webhooks, copied where possible, in the move to the new experience of Claude Security (beta, Enterprise plans).